**Q: Suppose a request from an unapproved user profile isn't refused in our EFS workspace. Does it just skip the safeguards? And where does its data land?**

It doesn't skip them. Enterprise Frontier Safeguards (EFS) still applies to that request, and the workspace's bucket holds its safety data.

This situation can happen. In a workspace with EFS on, Anthropic can refuse a request with a 400 approval error such as `storage_not_approved`, but some requests from unapproved user profiles might not be refused. A request that succeeds therefore doesn't prove that its user profile is approved. For the same reason, don't use the error as a way to find unapproved profiles, since it can miss them.